The bootstrap request is the call that the Claude for Office add-in makes at startup to a bootstrap endpoint, an HTTPS handler that an admin hosts to return per-user configuration. It is a GET to `bootstrap_url`, used exactly as configured. The `X-Claude-User-Agent` header is always present, while the `Authorization` header carrying the user's Entra token appears only when the add-in manifest sets `entra_sso=1`.

```
GET <bootstrap_url>                            # exactly as configured
Authorization: Bearer <entra_token>            # only if entra_sso=1 in manifest
X-Claude-User-Agent: claude-<app>/<version>    # always sent
```